**We're rolling out a new advisor configuration next week. Should the chats that are already open pick it up, or only fresh ones?**

Only fresh ones. For the Claude API advisor tool (beta `advisor-tool-2026-03-01`), where the request's model consults a second model, set `caching` once and change or remove the advisor only in new conversations. In practice, store the advisor definition with each conversation and keep reusing it until that conversation ends.

The reason is that removing the tool, or changing its `model` or `caching`, edits `tools` and invalidates the thinking blocks already in the history. Where the history-editing check is enforced, which is every account on Claude Opus 5.6, Claude Sonnet 5.6, Claude Fable 5.2 and Claude Mythos 5.2, your open chats would get a 400 unless that request and all later ones set `thinking.block_binding.prefix_mismatch_behavior` to `"drop_block"` (beta `thinking-binding-controls-2026-08-01`).